A language-learning app uses several Claude models for grading, hints and flashcards. Its developer wants every one of those calls to return data in a set shape, and must confirm that each model in the config file can do it.

The feature is structured outputs with a raw JSON schema, which make Claude's response follow a schema passed in `output_config.format`. It is stable and supported on these models:

- Fable: `claude-fable-5-2`, `claude-fable-5-1`, `claude-fable-5`
- Mythos: `claude-mythos-5-2`, `claude-mythos-5-1`, `claude-mythos-5`, `claude-mythos-preview`
- Opus: `claude-opus-5-6`, `claude-opus-5-5`, `claude-opus-5`, `claude-opus-4-8`, `claude-opus-4-7`, `claude-opus-4-6`, `claude-opus-4-5-20251101`
- Sonnet: `claude-sonnet-5-6`, `claude-sonnet-5-5`, `claude-sonnet-5`, `claude-sonnet-4-6`
- Haiku: `claude-haiku-5-5`, `claude-haiku-4-5-20251001`

She compares each `model` value in her config with these IDs. Her grader on `claude-opus-5-6`, hints on `claude-sonnet-5-6` and flashcards on `claude-haiku-5-5` are all covered.